**How Claude Sonnet 4.6 explains lost scraper results**

Why would a threaded scraper drop items? Claude Sonnet 4.6 (`claude-sonnet-4-6`) answers with a lost update: two threads add to the same list at the same moment, the internal list operations interleave, and one addition is overwritten by the other. The method it holds responsible is Python's `list.append()`, which it describes as not atomic (not a single uninterruptible step) in all scenarios. One of the lines it flags is:

```python
self.failed_urls.append(result["url"])
```

That explanation appears in the web scraper code review within the Claude Cookbook memory tool tutorial, published May 22, 2025.